`zoom-rtms` is the real-time media and transcript pipeline skill in the partner-built Zoom plugin for Claude. The plugin's Query Routing Playbook, a reference file of the `zoom-general` skill, routes a query there when it involves ingesting a live audio, video or transcript stream. The playbook's example of a Linux bot that streams a meeting transcript includes `zoom-rtms` for the live transcript/media stream. The plugin is kept in Anthropic's knowledge-work-plugins GitHub repository.